Suppose an MCP server running inside your sandbox overwrites a memory file on local disk, and the hosted store never receives the edit. In self-hosted Claude Managed Agents (beta), that outcome is expected for a memory store attached with `read_only` access. The setting is protection from upload only. MCP servers and custom tools served from the sandbox have the worker's permissions, so they can alter the local copy, and the agent's `bash` commands can alter it too.